**Q: I'm drafting a rollout plan for a Claude Enterprise MCP tunnel. In what order do the tasks happen, and whom do I assign them to?**

Plan three steps with two handoffs, assuming Anthropic has already given your organization access to tunnels for private Model Context Protocol (MCP) servers.

1. An Owner creates the tunnel and its tokens in claude.ai under **Organization settings > Tunnels** (`https://claude.ai/admin-settings/tunnels`).
2. The infrastructure team takes those tokens and runs the tunnel stack, a few containers from Anthropic's published images, in your network.
3. The Owner adds the connector under **Organization settings > Connectors**.

"Owner" covers any member who holds either the Owner or the Primary Owner role, so assign steps 1 and 3 to such a person.